**Q: What's the difference between tool search and skills? Both were suggested to me for cutting prompt size.**

They apply the same idea to different content. Both defer input tokens on the Claude API, meaning that material stays out of the model's context until it is needed. Tool search does this for tool definitions: deferred definitions are held back until Claude loads the ones it needs. Skills do it for instructions.

Pick by what is inflating your prompt. Many tool definitions point to tool search, and long instructions point to skills.

Deferring has a possible cost. It can add a call, or Claude may spend turns fetching something that it previously read inline, so let an eval decide whether to keep the change. Because it edits `system` or `tools`, introduce it between conversations.